**I always open a fresh chat when I want to tweak something, to keep things clean. Should I do that when adjusting a Cowork briefing too?**

For a briefing in Cowork, staying in the same conversation works better. Your first request establishes the context, since Claude has drawn on your connected tools to build it. Follow-up prompts in that conversation can then refine the result without querying everything again. So if you want more detail on a dashboard alert, a drafted reply to a Slack thread, or all mentions of one topic, send that request as the next message after the briefing.